**Required keys of `ContextUsageResponse`**

`ContextUsageResponse`, which `ClaudeSDKClient.get_context_usage()` returns in the Python Agent SDK, has eleven required keys, shown below. The `categories` key holds a list of `ContextUsageCategory` entries. Every entry carries `name`, `tokens` and `color`, and it may also carry an optional `isDeferred` flag.

```python
categories: list[ContextUsageCategory]
totalTokens: int
maxTokens: int
rawMaxTokens: int
percentage: float
model: str
isAutoCompactEnabled: bool
memoryFiles: list[dict[str, Any]]
mcpTools: list[dict[str, Any]]
agents: list[dict[str, Any]]
gridRows: list[list[dict[str, Any]]]
```